**claude-science-mac-gpu.json**

Removing `claude-science-mac-gpu.json` is the step that lets you answer the GPU question again in Claude Science remote control setup on an Apple silicon Mac, since setup asks only once. Press Ctrl+C in the terminal where you connected the Mac, open a new terminal window, and run:

```bash
rm ~/.claude/state/only-plugins/state/claude-science-mac-gpu.json
```

Connect again from that window, answer the GPU question, and say yes if setup asks to restart Claude Science. Then ask Claude in a new chat whether its code can use the GPU. With the GPU on, code can get out of the sandbox.